The `supplier-quote-request` skill in the Claude for Manufacturing plugin builds a demand picture for its supplier RFQ from history, open demand and forecast volume. When usage history is stale or the export has not refreshed, the skill states the window covered and its as-of date, rather than presenting an old demand picture as current. When purchase-order history is unavailable, it says that no current price exists for comparison rather than sourcing blind to what is being paid today.